Predictable costs for each team, with no limit placed on how productive an individual can be: that is the outcome Anthropic says organizations get from one of the controls offered for rolling Claude Cowork out across an enterprise. The control is the group-level spend cap. Anthropic describes these caps in its on-demand session "Deploying Claude Cowork across the Enterprise — with PayPal."